**Our security tooling has no browser. Is there a programmatic way to get at what the claude.ai Security posture page knows, or are we stuck with screenshots?**

The Compliance API is the programmatic route, and it has to be enabled before any of this works. Security posture is the page in claude.ai Organization settings, headed Security Center, that compares your Claude settings with Anthropic's recommended security controls.

With the Compliance API on, your tools can read two kinds of data. One is the set of changes that the page records, which arrive as Activity Feed activities. The other is the current result of each control that the endpoint lists, as of the time of the request. The page, the feed and the endpoint don't always match, because the endpoint's response omits some controls and some attestations.